**Skeleton for reading live agent output in Python**

*What's the basic shape of the streaming code for a Claude Managed Agents session?*

In the Python SDK for Claude Managed Agents (beta), the order is: open the stream in a `with` block, send the user message only once the stream is open, then loop over the stream and branch on `event.type`. Here `client` is an `Anthropic()` client and `session` is an existing session:

```python
with client.beta.sessions.events.stream(session.id) as stream:
    client.beta.sessions.events.send(
        session.id,
        events=[
            {
                "type": "user.message",
                "content": [{"type": "text", "text": "Write a script that prints 10 primes"}],
            },
        ],
    )

    for event in stream:
        match event.type:
            case "agent.tool_use":
                print(f"[Using tool: {event.name}]")
            case "session.status_idle":
                break
```

The send call sits inside the `with` block, ahead of the loop.